Every quarter, an operations engineer at a university runs scripts that manage API keys, update workspaces and export cost data. When a step fails, the script prints only "request failed", and he spends time working out which kind of problem occurred.

Named error codes solve this, and version 1.15.0 (2026-11-30) of the Anthropic TypeScript SDK added some in all three of his areas. The Admin API gained the `api_key_requester_unconfirmed` error code. Workspace updates gained the `user_profile_cleared` error code. The release also added error codes for cost report size limits.

He upgrades to 1.15.0 or later, then changes the scripts to recognize `api_key_requester_unconfirmed` around Admin API calls and `user_profile_cleared` around workspace updates. The export step gets a separate message for the cost report size limit codes.